The Makefiles written by a firmware-build agent keep arriving with their tab characters missing. The embedded team runs the agent in its own Alpine container image with `bash` installed.

Shell completion is consuming the tabs. A custom sandbox image for workers on a self-hosted Claude Managed Agents server needs four shell settings for the shell behind the worker's `bash` tool. Put these lines in the Dockerfile, before any `USER` line:

```dockerfile
ENV histchars=
RUN printf '\nset disable-completion on\n' >> /etc/inputrc
ENV INPUTRC=/etc/inputrc TERMINFO=/etc/terminfo HISTFILE=/dev/null
RUN test -r /etc/terminfo/d/dumb
```

`INPUTRC` names the file that turns off completion. An empty `histchars` stops `!` from acting as a history reference, and `HISTFILE=/dev/null` means that no history file is read or written. `TERMINFO` names the directory that holds the terminal description `d/dumb`. The `/etc/terminfo` path applies to Alpine with `bash` installed, and other base images use a different directory.